Numbered lists and bullet points are the formats Anthropic recommends for giving Claude instructions as sequential steps. Use them when the order of the steps matters or when every step has to be completed. The advice belongs to the "Be clear and direct" prompting principle and applies to current Claude models, including Claude 4.6 and later models and Claude Haiku 4.5.